**Importing both `httpx` and `httpx2` in one module**

`httpx` and `httpx2` are imported side by side when a module uses `httpx` both for version 1.x of the `anthropic` Python SDK and for other services. Only the objects bound for the SDK switch to `httpx2`, the maintained fork that 1.x is built on; the rest remain on `httpx`.

```python
import httpx
import httpx2
from anthropic import Anthropic

client = Anthropic(timeout=httpx2.Timeout(60.0, connect=5.0))  # Claude API
other_service = httpx.Client()  # unrelated to the SDK
```